**Q: In Claude Managed Agents, can one agent direct a few others that each get different tools?**

Yes, through the multiagent coordinator config. The Claude Cookbook recipe "Multiagent: coordinate a specialist team" (May 2026) demonstrates it. A coordinator runs three specialists with scoped toolsets to assemble a sales proposal: a web-search researcher, a file-reading librarian, and a rules-based pricer. The coordinator also consults an advisor entry before writing. An advisor is a more capable model that a working agent can consult during a turn.

The recipe covers the `multiagent` field, the `thread_created` and `thread_message_received` event types, and per-role tool scoping, which is the part that gives each specialist its own set of tools.